**Trussi AI: A Roofing CRM Inside Claude**

Trussi AI is a plugin listed in the Claude marketplace. It links Claude to Trussi, a CRM (customer relationship management system) for roofing businesses. Once the two are connected, a roofing team can work with its records in plain language from the chat. Team members can find projects and customers, track the pipeline and schedules, pull dashboards and reports, and log updates without leaving the conversation.

The plugin's capabilities fall into two broad kinds: asking about work and taking action on it.

On the asking side, a user can have Claude find and open a project or a customer. The job detail that comes with it covers status, quotes, files and measurements. Sales questions belong here too, since the plugin gives access to the sales pipeline, the dashboard and the leaderboard.

On the action side, Trussi AI can change records in the CRM. It can add comments, create calendar events, create quotes, and move projects through the pipeline. All of these actions are bounded by the permissions the user holds, so the plugin acts with the user's permissions rather than beyond them.

Trussi AI's marketplace page also carries a caution. Users should rely only on plugins from developers they trust. Anthropic does not control which tools developers make available, and it cannot verify that those tools will work as intended or that they won't change.